A cath lab supervisor notices that the hospital's outpatient claims rarely list the single-use equipment her team goes through. The cardiologist's report has no itemized list, only phrases inside the narrative.

Anthropic's procedure-coding skill, in the anthropics/healthcare repository, says each device consumed in a facility catheterization, endoscopy, interventional or implant procedure codes separately under hospital outpatient rules. These are C-codes within HCPCS Level II, the code set of one letter plus four digits. The devices it lists are guide wires, introducers or sheaths, diagnostic or guiding catheters, leads, stents, closure or embolization devices, and balloons.

Operative prose often names these in passing, as in "wire advanced," "sheath placed," or "device deployed". For that reason the skill tells Claude to read both the procedure narrative and the supply or implant log, and to pick out each single-use device the operator names.